**Memory tool: one API or several?**

One. The Messages API is the sole API listed as supporting the Claude memory tool, and its status there is Available for all models. In practice you send requests to `/v1/messages` with the `memory` tool included.

The tool lets Claude keep files under `/memories` across conversations. It is client-side, so Claude requests a file operation, your application performs it, and you return the outcome in a `tool_result` block. An error result looks like this:

```json
{
  "type": "tool_result",
  "tool_use_id": "toolu_01C4D5E6F7G8H9I0J1K2L3M4",
  "content": "Error: The path /memories/notes.txt does not exist",
  "is_error": true
}
```

No other API appears alongside the Messages API in the memory tool's support listing.